**C# SDK exception classes for the Claude API**

Every exception name in the Claude API C# SDK begins with `Anthropic`:

| Class | Thrown for |
|---|---|
| `AnthropicBadRequestException` | HTTP 400 |
| `AnthropicUnauthorizedException` | HTTP 401 |
| `AnthropicForbiddenException` | HTTP 403 |
| `AnthropicNotFoundException` | HTTP 404 |
| `AnthropicUnprocessableEntityException` | HTTP 422 |
| `AnthropicRateLimitException` | HTTP 429 |
| `Anthropic5xxException` | HTTP 500 and above |
| `AnthropicIOException` | network failure |

The base class is `AnthropicApiException`.